Coordinates in Claude's desktop actions refer to pixels of the screenshots the application sends back, and the tool declaration accepts no display dimensions. It also takes no `name`, unlike entries such as the bash tool's. Individual actions can be disabled through a `configs` field on the entry. These rules describe the computer use toolset in the Claude API, which is declared as follows:

```json
{
  "tools": [{ "type": "computer_toolset_20260801" }]
}
```